**The `tools` parameter under preserved thinking**

The `tools` parameter of a Claude API request must stay the same on every request in a conversation with a model that has preserved thinking, such as Claude Opus 5.6 or Claude Fable 5.2. It comes before all of the conversation's thinking, so adding, changing, or removing a tool there makes the existing thinking invalid. A single reworded sentence in a tool description is enough to do this. Deferred tools are the exception.